**The `with` block and `abort()` on a thread stream**

Python's `with` block and TypeScript's `abort()` play the same role for the Claude SDK's message thread helper (beta, header `message-threads-2026-08-12`): they end a stream that you stopped reading. Exiting the `with` block does it in Python. In TypeScript, either exit the loop or call `abort()`. This step matters because the helper records a response only when the stream gets to `message_stop`. A stream dropped before that point needs to be ended so that the thread is free for its next turn.